**Full tool list for the DeepL plugin in Claude?**

The DeepL plugin's page in the Claude marketplace lists 14 tools. In the alphabetical order shown there, they are:

- `correct-text`
- `download-document`
- `get-custom-instruction`
- `get-document-status`
- `get-glossary-dictionary-entries`
- `get-glossary-info`
- `get-source-languages`
- `get-style-rule`
- `get-target-languages`
- `list-glossaries`
- `list-style-rules`
- `rephrase-text`
- `translate-text`
- `upload-document`

These tools belong to a plugin that translates text and entire documents across 100+ languages, controls formality and tone, and rephrases or corrects writing from a Claude chat. The listing is at claude.com/marketplace/plugins/deepl.